Retention rules for Claude on Amazon's cloud differ by offering. One offering, Amazon Bedrock, has the cloud provider as data processor and documents its own retention and compliance controls. The other has Anthropic as data processor and carries over the data retention policy of the first-party Claude API unchanged. This second offering is Claude Platform on AWS.